Before a life sciences organization spreads AI across its work, Anthropic says it needs a strategy built around life sciences use cases, agreement among its scientific, regulatory and technical stakeholders, and governance that satisfies GxP (Good Practice) expectations, the FDA and the EU AI Act. These three pieces of groundwork form the opening step of Anthropic's Enterprise AI Transformation Guide for Life Sciences, which carries the title "Lay the foundation."